**Q: Do the `phases` in `meta` match up with my `phase()` calls by position, or do the names matter?**

The titles matter. In a Claude Code dynamic workflow script, `phase()` groups the agents that follow it under a title in the progress view, and the `meta` block at the top of the file can optionally list `phases`. If you do list them, give each entry exactly the title you pass to the corresponding `phase()` call.

A `phase()` title that has no entry in `meta` gets a progress group of its own. For example, if your entry says "Audit files" but the body passes "Audit" to `phase()`, those agents appear in a separate group. When you rename a phase, update the title in both places.